Green light or red light is all that a car-wash franchise's release script needs to know about its staff-training plugin. The developer is unsure which outcomes of the automatic check count as green, and what to do when no outcome arrives.

For the content scan in Claude Platform's Plugins API, two results let a version go ahead: `pass` and `warn`. The script should treat everything else as the scan blocking the version. That covers `completed` with `fail`, `completed` with `unknown`, and `errored`.

A scan that stays at `processing` needs a deadline that the developer picks, for example 15 minutes. Reaching it with the scan still `processing` also counts as blocked.

The script should not treat its first reading as final. If a later read of the version shows a different result, the later result is the one to act on.